**Q: Four sub-questions, six API calls in the log. What are the extra two? (LlamaIndex SubQuestionQueryEngine with Claude, Python)**

That count matches the Claude Cookbook notebook "SubQuestionQueryEngine" (March 1, 2024). There, LlamaIndex's `SubQuestionQueryEngine`, which divides a query spanning several documents into sub-questions, answered "Compare the investments made by Uber and Lyft" and logged six `POST https://api.anthropic.com/v1/messages` requests to the Claude Messages API:

- One request came before the line `Generated 4 sub questions.`
- Four requests went with the four sub-answers, one each.
- One more request was logged after the last sub-answer and before the final response was displayed.

Your two extra calls are the first and last items on that list. The notebook's other four-sub-question query, on revenue growth from 2020 to 2021, logged six requests in the same pattern.